A regional radio network keeps one Anthropic organization for experiments and another for the Claude agent that writes its live show notes. An engineer who switches between them has taped a reminder to her monitor: "Check which login before applying."

The Anthropic Terraform provider (in beta) can perform that check itself. Setting `organization_id` in the provider block pins the configuration to a single organization:

```hcl
variable "organization_id" {
  type = string
}

provider "anthropic" {
  organization_id = var.organization_id
}
```

From then on, every plan verifies that the credentials in use belong to the named organization. If they belong to a different one, the plan refuses to proceed. When she is still signed in to the experiments organization and plans the show-notes configuration, Terraform stops instead of proposing changes in the wrong place.